**Q: I've integrated plenty of REST APIs but not Asana's. How does it handle changing a task's project, followers or parent?**

It uses POST actions on the task's path, as listed in the asana-api skill's endpoint reference in anthropics/claude-tag-plugins. Each action takes its fields in the body `data`:

- `POST /tasks/{task_gid}/addProject` takes `project`, plus optional `section` and `insert_before`/`insert_after`.
- `POST /tasks/{task_gid}/removeProject` takes `project`.
- `POST /tasks/{task_gid}/addFollowers` and `POST /tasks/{task_gid}/removeFollowers` take `followers`, given as user gids (the string keys of Asana objects).
- `POST /tasks/{task_gid}/setParent` re-parents the task and takes `parent`, with optional positioning.

To check which projects a task belongs to, the Asana REST API offers `GET /tasks/{task_gid}/projects`.